The nightly check at a language-learning app company passes, but course designers insist that Claude ignores the instructions written for their channel. That channel is shared across two workspaces in the company's Slack Enterprise Grid.

The check uses the Claude Tag API (beta, Claude Enterprise organizations only) through the Python SDK:

```python
client = anthropic.Anthropic()

channel = client.beta.organization.claude_tag.slack_channels.retrieve(
    "slch_011CZkZmRt4vNq8sHbYw2KdX",
    include_inherited=True,
)

print(channel.settings.instructions)
```

This call combines the channel, workspace and Slack defaults levels, where Slack defaults are the organization-wide values set in claude.ai. Channels shared across Grid workspaces are a known gap: Claude might use only the Slack defaults there, whatever the API returns. The printed instructions therefore don't prove what Claude follows. The developer marks shared channels as unconfirmed in the nightly check and compares the designers' reports with the Slack defaults.